**Q: We need to add a parameter to a tool's schema in a live Claude conversation. Must we invent a new tool name?**

Keep the name. On the Messages API with the `inline-tools-2026-09-15` beta header, append a `role: "system"` message whose `tool_addition` block carries the revised definition under the existing name. From that message on, it replaces the previous definition. Here `db_query` gains a `limit` property:

```json
{
  "role": "system",
  "content": [{
    "type": "tool_addition",
    "tool": {
      "type": "tool_definition",
      "definition": {
        "name": "db_query",
        "description": "Run a read-only SQL query against the analytics database.",
        "input_schema": {
          "type": "object",
          "properties": { "sql": { "type": "string" }, "limit": { "type": "integer" } },
          "required": ["sql"]
        }
      }
    }
  }]
}
```

Moving a server tool to a newer version works the same way. The replacement must be the same type of tool.